**A combined first-running and final block: accepted, but risky**

A combined block is one `tool_result` that joins the text of an async call's first running result to the call's final result. It can come up on the Claude Messages API after the application leaves a response out of `messages` and the call finishes. The API accepts such a block. The risk lies in how Claude reads it: wording that says the work is still running can lead Claude to call the `wait` tool and not report the outcome. Sending the final result alone, with the job ID kept, is the recommended form.